**Six strings that select a Sonnet or Haiku model**

Setting `model` to `claude-haiku-5-5` on Claude Models on Google Cloud (Anthropic managed) gets Claude Haiku 5.5, and the dated `claude-haiku-4-5-20251001` gets Claude Haiku 4.5. The other four strings lead to the Sonnet family. Use `claude-sonnet-4-6` for Claude Sonnet 4.6, `claude-sonnet-5` for Claude Sonnet 5, `claude-sonnet-5-5` for Claude Sonnet 5.5, and `claude-sonnet-5-6` for Claude Sonnet 5.6.